Deciding which Tres Finance platforms need a standard blockchain address comes down to checking each `ParentPlatform` value against a blocklist. Names such as ANCHORAGE, BITGO, FIREBLOCKS, COINBASE, KRAKEN, BINANCE_EXCHANGE and CHASE are dropped as exchanges, custodians or banks, and whatever remains counts as on-chain. The blocklist serves only as a local heuristic for the on-chain filter, while the authoritative list of supported exchanges is retrieved live at Step EX-1 of the Exchange Flow. Claude applies this filter in Step OC-3 of tres-wallets-upload, from the TRES Finance plugin for Claude Code.